A Claude API bill that is higher than a team wants raises several options at once: cache, batch, change the effort level, switch models, combine models, or put budget controls in place. Claude Platform documents measured cost levers, cache and batch savings, and cost per task by effort level and by model, together with budget controls and multi-model guidance, in one place. The page is called Cost Optimization and lives at `https://platform.claude.com/docs/en/about-claude/models/optimizing-for-cost-and-intelligence.md`.